**Does the second backup model start from whatever configuration the first backup used? And is `max_tokens` shared across them?**

No to both. Server-side fallback on the Claude API (beta) builds every attempt from two inputs: your original request and that attempt's own `fallbacks` entry. Nothing passes from one attempt to the next.

`messages`, `system`, `tools`, `tool_choice`, and the other fields reach each model unchanged, and all attempts use the request's `service_tier`.

`max_tokens` is a cap on one attempt's output. If a model streams some text and is refused, the next attempt has its own limit, so the output across the whole stream can add up to more than that number. Account for this in any code that assumes a fixed stream length.